**Q: Is the returns-analysis skill only for polished investment committee materials? I mostly want rough numbers on deals early on.**

No, rough sizing is one of its stated uses. The returns-analysis skill in Anthropic's anthropics/financial-services repository lists three situations: sizing up a deal, stress-testing assumptions, and preparing returns exhibits for the investment committee (IC). Its trigger phrases cover both casual and formal requests: "returns analysis", "IRR sensitivity", "MOIC table", "what's the return at", "model the returns" and "back of the envelope". IRR here means internal rate of return and MOIC means multiple on invested capital, the two measures that the skill's private equity sensitivity tables report.